**Q: Upgrading an old integration to Claude Sonnet 5.6. We send a pile of beta headers for long context and thinking between tool calls. Which can go?**

That depends on your starting model. If you come from Claude Sonnet 4.5, Claude Sonnet 4, or Claude Haiku 4.5, remove these two headers, which Claude Sonnet 5.6 doesn't need:

- `context-1m-2025-08-07`
- `interleaved-thinking-2025-05-14`

The second is unnecessary because adaptive thinking on Claude Sonnet 5.6 runs between tool calls automatically. If you come from Claude Sonnet 4, drop two more:

- `output-128k-2025-02-19`
- `token-efficient-tools-2025-02-19`

One header needs a replacement: swap `fine-grained-tool-streaming-2025-05-14` for `eager_input_streaming: true` on each user-defined tool that needs it.